The import in Claude Desktop copies a user's chats and projects from Claude for Government Web into the desktop app. It has two prerequisites: Claude Desktop must be up to date, and the work email used in Claude Desktop must be the same one the person used on the web app. The import only copies. Projects that other people shared with the user are not brought over.